**Picking up a paused turn in another process**

If a worker shuts down while a long Claude response is paused, whichever process continues it needs saved state. It has to resend the request, include the blocks completed so far, supply the most recent token and, when there is a `container`, pass its latest ID. Saving the unfinished text too prepares for the situation where continuing without a token is the only option. These items are what the Claude API's Resumable Messages beta needs in order to resume later.